Norwegian Bank Investment Management (NBIM), which manages Norway's sovereign wealth fund, did not rely on Claude alone in its AI strategy. Anthropic's financial services guide to building autonomous AI agents lists complementary tools in NBIM's implementation, including Cursor for developers and Microsoft Copilot for Office tasks. These sat alongside Claude for Enterprise, which NBIM deployed to all 700 employees.